A Claude Max subscriber who still has leftover credits might wonder whether moving to a Team plan means losing them. If those credits were purchased directly from Anthropic, the unused ones come back as a refund. This holds for an in-place upgrade to the Team plan from any of the three individual plans: Pro, Max, or Ultra.